**How can I put a number on how well caching is working across my organization's Claude API traffic?**

Calculate cache efficiency, which is the share of input tokens that were read from cache. The Claude Cookbook's Usage & Cost Admin API guide derives it from Messages Usage API data (`usage_report/messages`, called with an Admin API key). First add up total input tokens: uncached input, cache creation and cache reads. Output tokens are not part of that sum. Then divide cache reads by the total and multiply by 100. In Python, with each `total_` variable summed over all time buckets:

```python
total_input_tokens = total_uncached_input + total_cache_creation + total_cache_reads
cache_efficiency = (
    (total_cache_reads / total_input_tokens * 100) if total_input_tokens > 0 else 0
)
```

The conditional returns 0 for a period with no input tokens, so the script never divides by zero.